**Retrieving a skill version with AWS credentials**

An AWS access key ID, secret access key, session token and region, plus a workspace ID, are the inputs for this signed request:

```bash
curl https://aws-external-anthropic.$AWS_REGION.api.aws/v1/skills/$SKILL_ID/versions/$VERSION \
    -H 'anthropic-version: 2026-10-21' \
    --aws-sigv4 "aws:amz:$AWS_REGION:aws-external-anthropic" \
    --user "$AWS_ACCESS_KEY_ID:$AWS_SECRET_ACCESS_KEY" \
    -H "x-amz-security-token: $AWS_SESSION_TOKEN" \
    -H "anthropic-workspace-id: $ANTHROPIC_AWS_WORKSPACE_ID"
```

The `--aws-sigv4` option makes curl sign the request with SigV4, and `--user` supplies the key pair. This is how the beta Skills API's Get Skill Version endpoint is called on Claude Platform on AWS.